**Case study: showing the inputs of a catalog-extraction eval in a hillclimb report**

A team evaluates prompts that pull product data out of supplier material. Each test case comes with input files, and graders want to see them beside the conversation in `report.html`. In hillclimb state schema v2, a test case is an `Example`, and its input artifacts belong in `attachments`, a list of `Attachment` objects shaped `{ kind?, ref, alt? }`. The transcript view places them above the first user turn.

```json
"attachments": [
  { "ref": "inputs/lamp.png", "alt": "Product photo" },
  { "kind": "pdf",  "ref": "inputs/datasheet.pdf" },
  { "kind": "html", "ref": "inputs/listing.html" },
  { "kind": "json", "ref": "inputs/fields.json" },
  { "kind": "file", "ref": "inputs/terms.docx" }
]
```

The photo has no `kind`, so its type is inferred from `ref`. The other entries name one of the nine permitted kinds, which are `image`, `svg`, `html`, `pdf`, `json`, `text`, `code`, `file` and `url`.

Every path above is resolved against the flow root; `ref` could equally hold a `data:` URI or a URL. When the report is built, a path to a file under 2 MB is embedded as a `data:` URI, and a larger one becomes a download chip.

With all five files under that size, graders see the following. The photo appears inline, as an `svg` would. The datasheet opens in a scrollable embed that uses the browser's own PDF viewer. The listing runs in a sandboxed iframe that scrolls. The field list sits in a `<pre>`, the treatment also given to `text` and `code`. The Word document is a `file`, the kind for docx, pptx and anything else, so like a `url` it shows as a download/open chip. Each attachment, whatever its kind, has a Hide/Show toggle.